# Troubleshooting `/resume` for sessions saved on an SSH host

This entry covers Claude Desktop 6.28899.6 or later on Amazon Bedrock, where `/resume` continues a Claude Code session saved on a Linux or macOS host.

**A session file is refused.** Look at the file's owner and mode on the host. Where the host can tell who owns a file, Claude Desktop rejects one that belongs to another user or that is writable by its group or by everyone. It tests this twice, when the session is selected and at the first message, and examines nothing finer. Make `~/.claude` writable by the SSH user alone.

**`This session may be open somewhere else` appears.** Claude Desktop has seen another process on the host. Go to the terminal where the session ran and enter `/exit`. Both places use one file, so messages can drop out of the conversation. Silence proves nothing, because Claude Desktop doesn't always see the other process.

**You need to know how far the list looks.** After running `claude auth status` on the host, which opens no session, Claude Desktop 7.37095.0 or later passes over sessions that it already has for the host. It then checks up to 60 other session files in the folder, starting from the newest. Names, sizes, and times reach the device within these limits:

| Location | Session files |
|---|---|
| The folder | Up to the 200 newest, or more if its path on the host is over 200 characters long |
| Each worktree of the folder | Up to 20 |

**Someone proposes reinstalling an older Claude Desktop.** Don't do this on a device whose user has already resumed a saved session. An earlier release starts the resumed session without the checks that the current release applies to it.